**"Did you mean" model warnings in Claude Code**

Either warning below means Claude Code doesn't recognize the model ID you set, and the ID nearly spells a model name or alias it does recognize:

```text
⚠ Model "<model>" isn't recognized · did you mean "<suggestion>"?
Claude Code doesn't recognize the model "<model>". Did you mean "<suggestion>"?
```

For a typo, change the ID to the suggestion wherever you set the model. For a deliberate ID, leave it alone, since the session sends it as written. Correct the context window if Claude Code assumes the wrong one for it.